The Claude Code Base Action has five inputs for workload identity federation, its way of authenticating with a GitHub OIDC token. `anthropic_federation_rule_id` holds the rule ID (`fdrl_...`) and requires the `id-token: write` permission. `anthropic_organization_id` is the Anthropic organization UUID. `anthropic_service_account_id` (`svac_...`) names the service account that the federated token acts as. `anthropic_workspace_id` takes a workspace ID (`wrkspc_...`), and `anthropic_oidc_audience` sets the audience for the GitHub OIDC token request. Each of the five defaults to an empty string.